Time zones need attention when a developer records times to work out Zoom usage minutes, and the recommended way to account for them is short: "Store all times in UTC". UTC stands for Coordinated Universal Time. This recommendation is one of four accurate-tracking practices in Minutes Calculation for Billing, a guide in the Zoom plugin, the partner-built Claude plugin in the repository anthropics/knowledge-work-plugins.